# Exercise: sort the tasks in a Claude Managed Agents integration

Claude Managed Agents integrations are organized as two distinct blocks. The setup block defines resources: the agent (a reusable, versioned config of model, tools, skills and system prompt) and the environment (the sandbox config, reusable across agents). The runtime block runs sessions, each of which is one run of the agent. Assign each task below to a block, then check the answers.

A team is building an agent that answers product questions and has one custom tool. Its to-do list reads:

1. Write the system prompt and tool list.
2. Respond when the agent calls the custom tool.
3. Push the environment definition to the platform.
4. Send the first `user.message`.
5. Obtain the agent's ID.

**Answers**

1. *Setup.* Agents are version-controlled definitions kept as files. The prompt is the Markdown body of `agents/<name>.md`, and `tools` goes in its YAML frontmatter.
2. *Runtime.* Custom tool calls appear on the session's event stream as `agent.custom_tool_use`, and the runtime code must handle each one.
3. *Setup.* The definition lives in `environments/<name>.yaml` and is synced with the `ant` command-line tool (2.18.0 or newer):

   ```sh
   ant apply agents/<name>.md environments/<name>.yaml
   ```

   If the team reuses an existing environment, it writes no environment file and uses that `env_...` ID instead.
4. *Runtime.* This message is the kickoff, the event that sets the agent working. Open the event stream before sending it.
5. *Setup.* After `ant apply` runs, the IDs of the synced resources are in `claude-lock.json`, for example at `resources["./agents/<name>.md"].id`. Copy the ID once into the app's config or environment variables for the runtime block to use.